The `trade-study-report` skill in Anthropic's Claude for Manufacturing plugin is not part of a named chain. It consumes directly from `design-space-explore`, the skill whose variant manifest it can read scores from. The skill describes this link as the same producer-consumer relationship that `breakdown-diagnosis` has with `daily-production-report` in Chain 4, one of the plugin's named chains.